**Is the Claude Files API still a beta feature in Ruby? I can't work out which header to send.**

You don't send one. The Claude Files API, which lets you upload a file once and refer to it by ID in messages, is out of beta. In the Anthropic Ruby SDK you reach it through `client.files`, with no beta header on the request. This form needs SDK 1.64.0 or later.

An upload looks like this, where `client` is your SDK client:

```ruby
require "pathname"

file = client.files.upload(
  file: Anthropic::FilePart.new(Pathname("report.pdf"), content_type: "application/pdf")
)
```

Nothing in that call opts into a beta. The other file operations also sit on `client.files`: `download`, `list`, `retrieve_metadata` and `delete`.